To receive live audio and transcripts from Zoom meetings, webinars and Video SDK sessions without writing socket code, the zoom-rtms skill (partner-built Zoom plugin, anthropics/knowledge-work-plugins) uses the `@zoom/rtms` SDK for Zoom Realtime Media Streams. On `meeting.rtms_started`, `webinar.rtms_started` or `session.rtms_started`, it builds a `new rtms.Client()` with handlers such as `onAudioData`, `onTranscriptData` and `onJoinConfirm`. WebSocket connections are automatic, and either `meeting_uuid` or `session_id` works in the payload passed to `client.join(payload)`.

```javascript
import rtms from "@zoom/rtms";

const RTMS_EVENTS = ["meeting.rtms_started", "webinar.rtms_started", "session.rtms_started"];

rtms.onWebhookEvent(({ event, payload }) => {
  if (!RTMS_EVENTS.includes(event)) return;

  const client = new rtms.Client();

  client.onJoinConfirm((reason) => {
    console.log(`Joined session: ${reason}`);
  });

  client.join(payload);
});
```